Lucía runs a small agency and lets an agent audit client websites overnight. One audit cost far more than she expected, and she wants any single run to stop before it spends five dollars.

The TypeScript Agent SDK has a `query()` option for this, `maxBudgetUsd`. It is a number in US dollars, unset by default, and it stops the query when the client-side cost estimate reaches that value. The estimate can pass the value, so she should leave headroom and set the number below her real ceiling:

```typescript
import { query } from "@anthropic-ai/claude-agent-sdk";

for await (const message of query({
  prompt: "Audit the site for broken links",
  options: { maxBudgetUsd: 4 },
})) {
  console.log(message);
}
```

The option counts only the call's own spend. If Lucía resumes yesterday's session, totals restored from that session don't count toward the limit, so it does not cap the cost of the whole conversation.